A dollar less per million input tokens, five dollars less per million output tokens, and reliable knowledge that runs to Oct 2026 instead of May 2026: these are differences a team sees when it leaves the legacy Claude Opus 5 ($5 input / $25 output at base price). The model that offers them is Claude Opus 5.6, priced at $4 / $20 per million tokens. It is the current Opus model, and developers whose code still sends requests to `claude-opus-5` should consider migrating to it, even though Claude Opus 5 remains available.